**Porting guide: moving a self-hosted worker from Python to Go**

The Python and Go SDKs offer the same helpers for self-hosted sandboxes in Claude Managed Agents (beta, header `managed-agents-2026-04-01`; Claude API and Claude Platform on AWS), under different names. The poller takes work items from the environment's queue, and the session tool runner runs tool calls for one session.

| Purpose | Python | Go |
| --- | --- | --- |
| Poller | `work.poller()` | `environments.NewWorkPoller()` |
| Whether to stop polling at an empty queue rather than wait for new work | `drain` | `Drain` |
| Milliseconds each poll waits | `block_ms` | `BlockMs` |
| Non-blocking value for that wait | `None` | `param.Null[int64]()` |
| Automatic stop signal | `auto_stop` | `AutoStop` |
| Value that disables it | `False` | `param.NewOpt(false)` |
| Session tool runner | `client.beta.sessions.events.tool_runner()` | `client.Beta.Sessions.Events.NewToolRunner()` |
| Runner's tool list | `tools` | `Tools` |
| Runner's concurrency option | `max_concurrent_calls` | `MaxConcurrentCalls` |
| Standard toolset | `beta_agent_toolset_20260401(env)` | `agenttoolset.BetaAgentToolset20260401(env)` |

Several rules carry over unchanged.

The poll wait accepts 1 through 999 and defaults to a 999ms long-poll. When a poll returns, the helper polls again without any code from you.

If the Python loop called `handle_item()` on an `EnvironmentWorker` (the end-to-end worker helper), the Go loop calls `HandleItem()`. That method posts the item's stop itself, so `AutoStop` needs `param.NewOpt(false)`.

The runner's `MaxConcurrentCalls` is the same option that `EnvironmentWorker` takes: it limits how many tool calls of a session run at the same time. For `Tools`, you set up `AgentToolContext`, the execution context for tool calls, yourself and pass it to the toolset function. The result is the six standard implementations: `bash`, `read`, `write`, `edit`, `glob` and `grep`.